What percentage of the deals involving a given competitor does your company win? That figure, computed competitor by competitor, is the competitive win rate. Alongside it, a win/loss analysis should keep apart outcomes driven by the product itself, such as features and quality, and outcomes driven by pricing, brand, relationship or timing. Both instructions appear in the competitive-brief skill of the product-management plugin that Anthropic publishes in anthropics/knowledge-work-plugins.